**I wrote a nightly script that lists everything we've uploaded to Claude and deletes the stale files. Will running it that often add to our bill?**

It won't. File operations in the Claude Files API, meaning upload, list and delete, are free. In the Python SDK (0.124.0 or later), those are `client.files.upload()`, `client.files.list()` and `client.files.delete()`, so a cleanup job made of list and delete calls costs nothing to run, and uploading a replacement file costs nothing either.

The charge appears at a different point: when a Messages API request references a stored file through its `file_id`, the file's content counts as input tokens and is billed that way. To understand spending related to uploaded files, look at the messages that use them, not at the housekeeping calls.